Priya maintains infrastructure for a logistics company. One of her Claude Managed Agents agents can start workflow runs, and she wants to know which saved agents a run's plan can draw on, and which revision of each.

The Anthropic Terraform provider (`anthropics/anthropic`, in public beta) answers this through its `anthropic_beta_agent` data source, which reads an agent by its required `agent_id`. The list she needs is `multiagent.multiagent_20261001.workflows.enabled.predefined_agents`. Predefined agents are saved agents that a workflow run's plan can use, each resolved to a specific version.

Every entry in that list has two read-only attributes:

```
id       (String)
version  (Number)
```

Because each entry is resolved to a specific version, the pair tells Priya both which saved agent the plan can use and which numbered version of it.